Zoe Lapomme, Engineering Manager at the no-code platform Bubble, described how Claude Code changed her engineering team's view of what is worth building. In Anthropic's case study she said: "It's less about things we couldn't do and more about things that weren't worth attempting before. The effort-to-reward ratio has shifted significantly."